# Briefing: The zoom-meeting-sdk-windows Skill

**Where it lives.** Anthropic's knowledge-work-plugins repository on GitHub contains a partner-built Zoom plugin for Claude, and zoom-meeting-sdk-windows is one of that plugin's skills. Its file is `partner-built/zoom-plugin/skills/meeting-sdk/windows/SKILL.md`. The subject is the Zoom Meeting SDK for Windows, and the coverage includes SDK architecture patterns and Windows message loop handling.

**How it is declared.** The front matter marks the skill as not user-invocable and gives five trigger phrases:

```yaml
user-invocable: false
triggers:
  - "meeting sdk windows"
  - "windows meeting sdk"
  - "windows meeting bot"
  - "c++ meeting sdk windows"
  - "custom ui meeting windows"
```

**What it expects to be in place.** Five prerequisites are listed. A developer needs a Zoom app with Meeting SDK credentials (a Client ID and Secret), Visual Studio 2019/2022 or later, Windows 10 or later, a C++ development environment, and vcpkg to manage dependencies. For generating the JWT token, the skill refers readers to a separate skill named zoom-oauth.

**Where newcomers start.** The recommended order of study has three stages. The SDK architecture pattern comes first. The authentication pattern follows, with the goal of a working bot that joins meetings. Third is the Windows message loop, which the skill identifies as the number one reason that callbacks fail to fire.

**Its rule for new projects.** The skill instructs Claude to avoid CMake and always to create a native Visual Studio `.sln` plus `.vcxproj` project. It places this rule among what it calls "hard-won preferences from real project experience."